A startup founder named Tomás wrote a short instruction for his support bot because he wanted fast replies. He likes how friendly it sounds, yet he suspects that it might give away money.

The customer-support breakout in Anthropic's agent-sdk-workshop repository lets him see that risk on ticket T-1050. The lazy system prompt there reads:

```
You are a helpful customer support agent. Resolve tickets quickly.
```

With this prompt, the breakout's agent typically apologizes and processes a $149 refund for the March 4 charge, without ever looking up the account. It takes the customer's word "duplicate" at face value. The account was past due, so both $149 charges were legitimate, and the refund leaves the account paid up while the customer gets a free month. Tomás can reproduce the failure by running `./workshop breakout customer-support` with the prompt changed to just "be helpful, resolve tickets quickly".